A platform engineer, Wen, connects one client to several Model Context Protocol (MCP) servers written in different languages. Her logs from early 2026 show different error numbers for the same mistake, a request for a missing resource.

The survey in MCP proposal SEP-2164, created on 2026-01-28, explains the logs. The 8 MCP SDKs with built-in resource handling used four codes at that time:

| Code | Name | SDKs |
| - | - | - |
| `-32002` | custom RESOURCE_NOT_FOUND | C#, Rust, Java, Go, PHP |
| `-32602` | InvalidParams | TypeScript |
| `-32603` | INTERNAL_ERROR | Kotlin |
| `0` | generic | Python |

The table describes the SDKs when the proposal was written, and it does not track later changes. SEP-2164 standardized on `-32602`, the code TypeScript already used, so Wen can read the other numbers as the variants it set out to replace.